**How did an outsider resolve my finding?**

The owner of a Claude Security scan project sees a finding resolved by a colleague she never added. In the Compliance API feed (`GET /v1/compliance/activities`), the `claude_security_finding_updated` activity explains the permission through `access_via`:

- "owner": the actor owns the scan project.
- "member": the actor was added individually.
- "organization_share": the project is shared with the actor's organization.
- "organization_admin": the actor administers the organization's security scanning.
- "organization_capability": the actor holds an all-projects capability, such as "Manage all projects", which applies to every project in the workspace.

The value can also be "unspecified". She may find no value at all: the field is absent when an automated process made the change or no project relationship was involved, and events recorded before it was introduced omit it.